**Two Drafts Compared**

Consider two hypothetical drafts of the same equity research report, judged by the Task 5 (Report Assembly) reference of the initiating-coverage skill in the equity-research plugin of Anthropic's anthropics/financial-services GitHub repository. Draft A breaks several rules and Draft B follows them.

**Company research.** Draft A rewrites the 6-8K words produced in Task 1. Draft B carries them over almost verbatim, reformats them, adds charts and saves its writing effort for the quantitative parts, namely projections, scenarios and valuation.

**Chart placement.** In Draft A the charts sit together at the end, and some are mentioned without being inserted. In Draft B each chart is embedded in the document directly after the paragraph on its topic, at a rate of one every 200-300 words.

**Page density.** Several pages of Draft A are sparse or contain text alone. Each page of Draft B has both text and visuals and aims for 60-80% density.

**Comparable companies.** The comps table in Draft A lists peer companies and stops there. Draft B adds the required statistical summary of five measures: max, 75th percentile, median, 25th percentile and min.

**Delivery.** Draft A is handed over as a single file. Draft B is saved under the pattern `[Company]_Initiation_Report_[Date].docx`, for which the reference's sample is `Tesla_Initiation_Report_2024-10-27.docx`. It is packaged together with the supporting deliverable from Task 2, `[Company]_Financial_Model_[Date].xlsx`.